Over winter break, a literature instructor hears a colleague describe seeing a course drawn as a map of prerequisites, and he wonders where to try it on the survey course whose middle weeks keep moving. The syllabus-planning workflow runs in Claude on web or desktop at claude.ai. He attaches his syllabus to a chat and asks which topics depend on which. Claude draws a dependency graph right in the chat, showing which weeks are locked by real prerequisites and where he has room to rearrange. A topic list with week numbers is sufficient, and naming the book he teaches from sharpens Claude's suggestions for alternative orderings.